Ask Aya, the Claude-based AI support tool of the National Domestic Workers Alliance (NDWA), can inform the organization's wider work as well as help individual users, according to Chief Strategy and Impact Officer Alistair Stephenson. He attached a condition: "Done safely and responsibly, Ask Aya can also help us understand the patterns workers are facing across the economy in ways that strengthen our campaigns, policy work, and standards-setting without compromising individual worker privacy." He made the remark in a Q&A with Anthropic.